# Worked Example: Building a Scored Comparison Table

This example follows the rules of `trade-study-report`, a skill in the Claude for Manufacturing plugin that compares design options. All figures are invented for illustration.

A team weighs three brackets on cost (weight 30), mass (25) and stiffness (45). All three criteria are ratings where higher is better, but cost and mass use a 1–10 scale and stiffness uses 1–5.

**Scales.** When scores sit on inconsistent scales, such as 1–5, 1–10 or raw units, the skill normalizes them and shows the normalization. This example divides each rating by the top of its scale.

**Constraints.** Bracket C violates a hard requirement. The skill checks compliance separately from scoring, so C is disqualified rather than given a low score. It stays out of the ranked comparison and goes on its own list with the violated requirement named.

**Totals.** Each option's weighted total is score × weight, summed, and the options are then ranked. Each cell below reads raw score, normalized score, contribution.

| Rank | Option | Cost (30) | Mass (25) | Stiffness (45) | Total |
|---|---|---|---|---|---|
| 1 | B | 5, 0.5, 15 | 9, 0.9, 22.5 | 4, 0.8, 36 | 73.5 |
| 2 | A | 8, 0.8, 24 | 6, 0.6, 15 | 3, 0.6, 27 | 66 |

The skill's table is options × criteria, with an explicit rank column and each contribution (normalized score × weight) beside its raw score, so a total can be traced without a calculator. A real table also cites every score to its source, which this illustration omits.

Had A and B finished within noise of each other, the skill would say so explicitly instead of presenting a false winner.